"The mechanism is wired" describes an eval whose score responds to the component it is supposed to depend on, such as a tool, a memory store or an instruction file in a Claude API application. Confirming it takes two runs. With the component disabled, the score should drop. With it enabled, the transcripts should show it engaging. A score that barely moves either way means the eval is not measuring the lever you plan to pull.